**Q: Claude Code told me "Plugin is now active." but added something about an MCP server underneath. So am I done or not?**

Partly. In the install summary, `Plugin is now active.` means that the plugin is usable in your current Claude Code session.

The extra note matters if it starts with `Its bundled MCP server needs`. It means that the MCP server shipped inside the plugin can't start until you set its options. To set them, run `/plugin`, open the **Installed** tab, select the plugin, and choose **Configure**.

When `Plugin is now active.` appears with no such note after it, you can go straight to confirming the install by typing `/` and looking for the plugin's skills.